**Chat, Cowork, and Code in Claude Desktop (Claude for Government)**

The Claude Desktop application in Claude for Government offers three ways to work with Claude. Chat is for simple conversations. Cowork handles longer tasks and works with a local workspace folder on the user's device. Code is meant for software development. All three belong to the one desktop application, which is distinct from the standalone Claude Code command-line tool.